A platform engineer named Tomás tidied up the configuration files of a demo before handing it to his team. Now the command that creates the cloud resources complains that it cannot tell what kind of resource one file describes.

In the Sentry autofix quickstart from anthropics/claude-quickstarts, that complaint from `ant apply` about `vault.yaml` has two possible causes. The file may have lost the line that declares its type:

```yaml
type: vault
```

The other cause is an `ant` CLI older than 1.34, the first release whose `ant apply` manages vaults. The vault is how the Sentry MCP credential gets attached to each Managed Agents session.

Tomás should open `vault.yaml` first and restore the `type: vault` line if it is gone. If the line is present, the fix is to upgrade `ant` to 1.34 or later.